**How to Build Sensitivity Tables Under the dcf-model Skill**

In the dcf-model skill from Anthropic's financial-services repository, a "sensitivity table" is a simple 2D grid with row headers, column headers and a formula in each data cell. The term does not refer to Excel's Data Table feature (Data → What-If Analysis → Data Table). Claude is told to write regular Excel formulas into the cells with openpyxl, the Python library the skill uses when generating a standalone .xlsx file. Inside a live Excel session, the same principles apply through Office JS instead.

1. **Place the tables.** They belong at rows 87+ of the DCF (discounted cash flow) sheet, stacked vertically, and not on a separate sheet. WACC (weighted average cost of capital) vs Terminal Growth occupies rows 87-100, Revenue Growth vs EBIT Margin rows 102-115, and Beta vs Risk-Free Rate rows 117-130.
2. **Write the headers.** Row and column headers hold the assumption values to test.
3. **Fill every data cell.** Each formula takes its row header value (for example, WACC = 9.0%) and its column header value (for example, Terminal Growth = 3.0%), recalculates the full DCF with them and returns the implied share price. Three 5x5 grids of 25 cells make 75 formulas, all required.
4. **Generate them in a loop.** A Python loop produces the formulas. Linear approximation shortcuts, placeholder text, empty cells and notes about manual steps are ruled out.
5. **Format.** Apply conditional formatting with a green scale for higher values and a red scale for lower ones, bold the base case cell, and leave 1-2 blank rows between tables.

The tables must be fully functional when the user opens the file, with no manual intervention.